A contractor named Dele has inherited a Model Context Protocol (MCP) server for a public library's catalogue. While some requests run, the server sends the client small messages tagged with words like "warning", and Dele wants to know what they are before changing anything.

They come from MCP Logging, a standardized way for servers to send structured log messages to clients. The client controls verbosity for each request through `_meta`, the request's metadata field. The server answers with notifications that contain three things: a severity level, an optional logger name, and arbitrary JSON-serializable data. A message without a logger name is therefore valid, and the data has no fixed shape.

Dele should know that Logging is deprecated as of protocol version `2026-07-28`. Existing implementations SHOULD migrate to `stderr` logging for stdio transports or to OpenTelemetry for structured observability.